**How recent is Claude Opus 4.8's knowledge? It came out in May 2026, so I figured it knows things up to then.**

The release date and the knowledge cutoff are different things. Claude Opus 4.8 was released on May 28, 2026, but its reliable knowledge cutoff is January 2026. That term means the date through which a model's knowledge is most extensive and reliable.

A second date, the training data cutoff, is listed separately, and for Claude Opus 4.8 it is January 2026 as well. The two match on this model.

If your application depends on developments later in 2026, note that Claude Opus 5.6, the current Opus model, has a reliable knowledge cutoff of October 2026.